Someone searching a Claude data export for an artifact's text, files, comments, earlier versions, or files uploaded to it will not find them, because artifacts are exported as a list of links. Saved data is excluded too, although it may still show up for accounts that Anthropic's removal of it from exports hasn't yet reached. Beside each link, the list can carry a title, description, type, dates, view counts, and the number of people the artifact is shared with.